# Troubleshooting `anthropic_beta_agent` in the Anthropic Terraform Provider

The `anthropic_beta_agent` resource manages a Claude Managed Agents agent. Three situations can stop a change from going through, and each has a specific remedy.

## Terraform refuses to destroy or replace the agent

Destroying or replacing the resource archives the agent, and the `deletion_protection` argument guards against that. Its default is `true`. The remedy takes two steps, in order:

1. Set the argument to `false` and apply that change.
2. Then destroy or replace the agent.

```terraform
deletion_protection = false
```

## The API no longer accepts a beta value

The `betas` argument is a list of strings that the provider sends in the `anthropic-beta` header. They are added to `managed-agents-2026-04-01`, which is always sent, and to whatever the provider's own `betas` setting contains. An edit that touches only this list updates the resource in place. When the API stops accepting one of the values, correct the list and then run:

```sh
terraform apply -refresh=false
```

## An MCP server is rejected

The `mcp_servers` argument lists the MCP servers that the agent connects to. Check the list against three rules. It can hold no more than 20 servers. Each name must be unique within the array. Each server must also be referenced by an `mcp_toolset` in the `tools` argument, because unreferenced servers are rejected. Adding a server is therefore a change in two places: an entry in `mcp_servers` and a matching `mcp_toolset` in `tools`.